A chief operating officer at a logistics firm has two requests on her desk. Her staff want an AI assistant for daily work, and her product team wants to add AI features to the app that customers use. She wonders whether these are one purchase or two.

Anthropic's Claude enterprise solutions page describes them as two routes. Claude Enterprise deploys Claude to the workforce, which answers the staff request. Claude Platform builds Claude into the organization's own products, which answers the product team. She can choose whichever products and platform suit each group. The split does not mean choosing between models: Anthropic says the same frontier models power every surface, from business apps to developer tools.